**Q: The BioRender connector for Claude only searches existing templates, right? It can't make anything new?**

That is mistaken. Searching BioRender's library of scientific templates is one part of what the BioRender connector in the Claude marketplace offers, but its listing also says that it can "generate custom first-draft figures with AI." You can therefore work in either direction: look for a template in the library that suits your subject, or have a custom figure generated for you. Note the wording "first-draft": the listing presents the generated figures as initial versions, and you can open them in BioRender to keep editing.